A user does not have to call a skill explicitly to get Airflow help from Claude, because the prompt itself can cause a skill to be invoked automatically. Triggering a skill directly remains an option for anyone who prefers it. This is how the marketplace listing describes usage of Astronomer Data Agents, the data engineering plugin for Apache Airflow and Astronomer.